**Q: Subagent versus skill: what's the difference?**

A skill tells Claude how to do something. A subagent is a separate, narrowly scoped helper agent that Claude can delegate to in the middle of a task.

As Anthropic's guide to Claude for the legal industry describes it, a subagent runs in its own context window with its own system prompt and tool access. It completes one bounded job and then reports back. The guide's examples of such jobs are checking a citation, extracting a clause and auditing defined terms. A skill, for comparison, is a reusable workflow, such as one that enforces Bluebook citation format.